Three conditions should be confirmed before a team moves from one agent to several coordinated ones, according to Anthropic. There must be genuine constraints, the division of work among agents must follow context, and there must be clear points at which the work can be verified. Anthropic gives the checklist because it regards multi-agent systems, meaning multiple LLM instances with separate contexts, as powerful yet not the right fit everywhere. The list appears in the conclusion of its January 23, 2026 article "Building multi-agent systems: When and how to use them."